Suppose a script inside a `limited` cloud sandbox reads `ANTHROPIC_API_KEY`, and the key turns out to belong to the same organization that runs the session. If the script's call isn't among those that fail with a key from any organization, the six main migration steps for Claude Managed Agents (beta) leave both the call and the key alone. Work remains even so: the call should leave the sandbox, and the key should be taken out too. Both actions belong to a job handled apart from the main steps, the removal of the session organization's keys.